**`$.fs.list` in the Claude Code mods API**

`$.fs.list(path)` is the directory listing method of the mods API, the `$` argument that a Claude Code mod's hooks receive. It returns the entries of one directory and isn't recursive, so the contents of subdirectories are not included. Each entry has the shape `{ name, kind, size, isLink, mtimeMs }`. For a file, `mtimeMs` holds the modification time in milliseconds since the epoch. For any other kind of entry, `mtimeMs` is `0`.

```javascript
// Inside a hook
const entries = await $.fs.list('src')
// each entry: { name, kind, size, isLink, mtimeMs }
```